A fishing-charter operator's developer is converting a Python trip planner so that the SDK handles the back-and-forth with Claude. The old code passed a list of hand-typed dictionaries describing each action, and she wonders whether those go into the new call.

They do not. With the beta tool runner, `client.beta.messages.tool_runner()`, the `tools` argument holds the functions themselves, each decorated with `@beta_tool`, in place of JSON schema dicts. The call also takes `model`, `max_tokens` and `messages`. Chaining `.until_done()` gives back the final message once the loop has completed.

```python
import json
import anthropic
from anthropic import beta_tool

client = anthropic.Anthropic()

@beta_tool
def list_boats(date: str) -> str:
    """List boats available on a date.

    Args:
        date: Date in YYYY-MM-DD format.
    """
    return json.dumps({"boats": ["Marlin"]})

final_message = client.beta.messages.tool_runner(
    model="claude-opus-5-6",
    max_tokens=1024,
    tools=[list_boats],
    messages=[{"role": "user", "content": "Which boats are free on 2026-05-09?"}],
).until_done()
```